Missing prompt and response text is normal for one kind of flagged message in the Enterprise Frontier Safeguards beta. If the message in a Safety Case (a potential policy violation for your team to review) came from Anthropic's Claude Managed Agents service, you get an identifier for the session in their place, and you use it to see what the session did. Reading the message through the Safety Cases API gives you that ID, and so does opening the message's Transcript file.